A key in a Claude Enterprise organization that holds exactly one scope, `read:analytics`, has a prerequisite. Access to the Claude Enterprise Analytics API must be in place before any key with that scope is created. With access obtained, you create an Enterprise Admin API key and select `read:analytics` alone. The result is what people also call an Analytics API key.